The Messages API is how developers use fine-grained tool streaming, the Claude feature that hands over a tool's input piece by piece without buffering or validating it on the server. It is the single API named in the feature's support table. Its entry there shows the status Available, and the model coverage is given as all models.